**Q: Any Opus model should be fine as the advisor for Claude Sonnet 5.5, yes?**

Not any. The Claude API's advisor tool pairs an executor model with an advisor model, and the executor limits which advisors are accepted. With Claude Sonnet 5.5 as the executor, the tool rejects three: Claude Opus 4.8, Claude Opus 4.7 and Claude Sonnet 5.

This restriction is one of five breaking changes in Claude Sonnet 5.5 relative to Claude Sonnet 5, so a setup that names one of those three advisors needs a different one before you switch. Claude Sonnet 5.5 is the previous Sonnet, succeeded by Claude Sonnet 5.6, and it is still served.